**After I refresh, can I keep using the old token until it expires?**

*I assumed both tokens overlap for a while. Instead, the Claude API returned a 401 for the older one and called it revoked.*

Don't count on an overlap. In the linked billing beta, a refresh replaces the customer's access token and revokes the earlier one too. A token returns 401 `authentication_error` for any of three reasons: it expired, a refresh replaced it, or it was revoked. Because your own refresh counts as a revocation, seeing "revoked" in `error.message` doesn't by itself mean that the connection ended. (The connection is the record tying the customer's Claude organization to your user profile.) Send the request again with the newest access token.